An equity research associate asked an agent to cover "company financials" and gave the automated checker the same two words. A draft citing a press release sailed through.

With Outcomes in Claude Managed Agents (beta `managed-agents-2026-04-01`), the grader agent checks what the `rubric` spells out, so the rubric should always be more specific than the task in `description`. The Claude Cookbook brief on EV fast-charging economics shows the gap. Its task says only "Named-operator economics." Its rubric reads:

```
5. Named operator: the GAAP net income or net loss from a specific public charging operator's most recent 10-K or 10-Q, and the citation for it must be the SEC filing itself (sec.gov), not a press release, earnings-call recap, or news article.
```

The associate can rewrite her own criterion the same way, naming the figure, the filing type, the required site and the substitutes that fail.